`agent_id` is a field in the TypeScript Claude Agent SDK, v0.3.292 or later, carried by every assistant and user message that a subagent produces. Its value is the `task_id` found on that subagent's task events, such as `task_started`. Resuming the subagent, which continues it with its earlier history, leaves `agent_id` unchanged.

```typescript
const msg = message as any;
if (msg.agent_id) {
  console.log(`  agent_id: ${msg.agent_id}`);
}
```